**Which permission rule lets a saved workflow start under `claude -p`? I only want to allow one of them.**

Add `Workflow(<name>)` to your allow rules, putting the saved workflow's name in the parentheses. For a workflow saved as `triage-issues`, the rule is:

```text
Workflow(triage-issues)
```

That approves this one saved workflow by name. The bare rule `Workflow` is broader and approves every workflow.

Both forms work in `claude -p` and in the Agent SDK. In those runs Claude Code shows no approval prompt for a dynamic workflow (a script that orchestrates many subagents). The Workflow tool call is instead evaluated like the session's other calls, so deny rules, ask rules, and `dontAsk` mode apply to it as well.